Path A, the connected repository, is one way the integration-management skill in Anthropic's claude-for-legal corporate-legal plugin obtains an acquired company's contract list in `--contracts` mode. The repository can be Google Drive, Box, SharePoint, or a VDR (virtual data room) that is still accessible post-close. For every document found, the skill tells Claude to record the filename and file path, then read it and identify the counterparty, the contract type, the assignment clause text, the change of control clause text if present, and the annual value if stated.